**`ask` is not limited to custom tools**

`evaluated_permission` can be `ask` on any tool-use event in a Claude Managed Agents session created with async tools, and `agent.custom_tool_use` is just one of those events. Whenever the value shows up, the client allows or denies the call on arrival, without waiting for an idle. In the Python SDK, with `call` being the tool-use event, the answer is a `user.tool_confirmation`:

```python
client.beta.sessions.events.send(session.id, events=[
    {"type": "user.tool_confirmation", "tool_use_id": call.id, "result": "allow"},
])
```

To refuse the call, the client sends `"deny"` as the `result`.